`slack_channels.create` in the Python SDK sets up a Slack channel in the Claude Tag API, the Claude Enterprise beta for configuring Claude Tag (Claude as a teammate in Slack). It takes Slack's own workspace ID, found in `slack.workspace_id` in the workspace list, the channel ID from the channel's details in Slack, and any settings.

```python
client = anthropic.Anthropic()

channel = client.beta.organization.claude_tag.slack_channels.create(
    slack={"workspace_id": "T01ABCD2EFG", "channel_id": "C05HJKL6MNP"},
    settings={"instructions": "Answer in the language of the question."},
)

print(channel.id)
```

The result is a `slack_channel` object whose API `id` looks like `slch_011CZkZmRt4vNq8sHbYw2KdX`.